**Troubleshooting self-hosted Claude Managed Agents**

These entries apply when you host the Managed Agents service yourself with `cma-server`, the server that provides the API, runs the agent loop, and stores agents and sessions.

**Agents and session history vanished after a restart.** Check whether the server has a database. With none, `cma-server` holds everything in memory, and restarting wipes it. Use PostgreSQL, version 16 or later, so that the data outlasts the process.

**The agent's shell or file tools don't run.** The server talks to the inference provider when the agent needs the model, but it never runs a shell or file tool itself. A worker does that. A worker is a program that takes work from the server and executes those tools in your sandbox, and it is either an `ant beta:worker` command or an SDK worker. Confirm that one is running. Note the direction of the connection while checking the network: workers poll the server for work.

**You need to create an environment or an environment key.** Use the admin CLI, `cma-server-admin`, which creates environments together with their environment keys. An environment key is the credential held by workers that poll the server, and it authenticates one environment's work queue and that environment's sessions.

**The admin CLI won't run on an operator's machine.** Compare the machine with the platforms that `cma-server-admin` runs on: Linux on x86-64, Linux on Arm, and macOS on Apple silicon.